**Retested with the correct file, and "Another organization's External Storage" won't clear. Could I rename the bucket but reuse the KMS key and roles?**

No. The replacement needs a new bucket name together with a key and roles of its own. That is the fix in Enterprise Frontier Safeguards (beta) whenever this **Test setup** check still fails after a retest, and also when no other Anthropic organization has used your AWS account.

In the Claude Console, begin from **Connect storage**. **Finish setup** won't work for this, since it keeps the AWS account and the bucket name that you entered originally. If the new Amazon S3 bucket fails on the same check, tell your Anthropic account team.